A pub-trivia host wants a small Python script that checks answers by asking Claude, and wonders how little code a single question takes.

With the Anthropic Python SDK installed (`pip install anthropic`), one call to `client.messages.create` does it. The basic Claude API request carries three arguments: `model` names the model, `max_tokens` is the token limit for the reply, and `messages` is a list of turns, each with a `role` and `content`.

```python
import anthropic

client = anthropic.Anthropic()

response = client.messages.create(
    model="claude-opus-5-6",
    max_tokens=16000,
    messages=[
        {"role": "user", "content": "What is the capital of France?"}
    ]
)
for block in response.content:
    if block.type == "text":
        print(block.text)
```

`anthropic.Anthropic()` finds credentials in the environment: `ANTHROPIC_API_KEY`, `ANTHROPIC_AUTH_TOKEN` or an `ant auth login` profile. The reply arrives as a list of content blocks, which is why the script checks each block's `type` before printing its text.